Eun-ji Moyo heads talent for a design agency and added a portfolio presentation to interviews last quarter. Recent hires seem stronger, and she is proud of the change, but her export is large and untidy, and she suspects she may be seeing what she hopes to see.

Claude Opus 5.5 scans large files and datasets before it responds, so it can work with messy real-world numbers without oversimplifying them. After Claude has built a workbook auditing her interview signals, a useful follow-up is to push on the signal she most wants to believe. She could ask: "Walk me through which interview criteria predict success once base rates are factored in. Is the portfolio presentation a real signal, or are we seeing what we want to see?"